**Q: My command file parses fine and sits in the right folder. What's worth checking in the frontmatter beyond that?**

That is Level 2, frontmatter field validation, in the testing guide of the command-development skill, which belongs to the plugin-dev plugin in Anthropic's claude-plugins-official repository. Frontmatter is the YAML block at the top of a Claude Code slash command file, holding fields such as `model`, `description` and `allowed-tools`. Level 2 asks three questions about those fields: whether their types are correct, whether their values fall in valid ranges, and whether required fields, if there are any, are present. The guide supplies an example script, `validate-frontmatter.sh`, for this level.